Marta, a backend engineer, has set aside a week to write code that converts a hosted agent's event stream into something her chat frontend understands. She wonders whether anyone has already done it.

For Claude Managed Agents and the AG-UI protocol, the npm package `@ag-ui/claude-managed-agents` is the upstream adapter, and it does the whole translation. It provides:

- one AG-UI thread per managed session
- live text previews via event delta streaming
- tool activity as `TOOL_CALL_*` events
- thinking as `REASONING_*` events
- interrupts on disconnect
- a per-turn time cap

The copilot-kit-ag-ui quickstart, a finance assistant chat app in the anthropics/claude-quickstarts repository, relies on this package and contains no bridge code of its own. Marta can read its `server/src/index.ts` to see the adapter registered on an Express server.